The label `cma-server` appears in the `metadata.user_id` field of model calls from a self-hosted Claude Managed Agents server when no identifier has been configured. This holds for `anthropic`, for `foundry`, and for a `gateway` provider that uses `format: anthropic-messages`. The field can't be disabled, and all model calls fail if the provider or a proxy in between refuses it. You can replace the label with a single identifier of your own, which will also show up in the startup log, by setting `inference.metadata.user_id` (environment variable `CMA_INFERENCE__METADATA__USER_ID`).